After a brewer settles on a recipe, a brewery planning agent on Claude Haiku 5.5 swaps in new instructions and an ingredient-ordering tool. It resends the whole conversation and gets a 400.

Message threads (Messages API beta) accept `system` and `tools` only on a create request, so resending everything in a new one is correct. The problem is earlier reasoning. On Claude Fable 5.2 and 5.1, Claude Mythos 5.2 and 5.1, Claude Opus 5.6 and 5.5, Claude Sonnet 5.6 and 5.5, and Claude Haiku 5.5, changing either field invalidates existing `thinking` and `redacted_thinking` blocks, and the request can fail. Removing every such block avoids this, though the model then answers without that reasoning. In Python, with `history` as the app's own copy:

```python
drop = {"thinking", "redacted_thinking"}
messages = [
    {**m, "content": [b for b in m["content"] if b["type"] not in drop]}
    if isinstance(m["content"], list) else m
    for m in history
]
```